Whether an Etsy seller has one listing to optimize for search or a whole group of them, the same Claude marketplace plugin handles both cases, and according to its marketplace listing each change needs the seller's approval. That plugin is SEO Optimize Listing for Etsy.